A management consultant is building a slide on the biggest company-wide AI rollouts. She has found two different headcounts for one Latin American e-commerce firm and needs to know which to use and how to attribute it.

Both appear in Anthropic's case study on Mercado Libre. A quote in it says: "Claude Cowork now reaches 31,000 employees—one of the largest enterprise deployments globally." Elsewhere the case study gives more than 26,500 people, a count tied to the non-engineering teams across which Cowork spread, among them marketing, HR, legal and compliance. For a slide on the size of the Claude Cowork deployment, the 31,000 figure is the one that comes with the claim about global ranking. She should present that ranking as the quote's own claim and the number as current at the time of the case study.